**What can I slice by project, overall?**

*Total beginner. We use projects and label them with tags. What are my options for seeing tokens and dollars along those lines?*

The Usage and Cost Analytics API offers four, and its usage endpoint and cost endpoint accept identical parameters for them. The feature is in beta and uses the beta header `analytics-usage-cost-2026-08-24`.

Two options group the report. `group_by[]=claude_project_id` yields a row for every project, and `group_by[]=tags.claude_project[cost_code]` yields a row for every value of that tag. The other two filter it. `claude_project_ids[]=claude_proj_...` keeps only the projects you name, and `tags[claude_project][cost_code][]=CC-4410` keeps only usage with that tag value. Replace `cost_code` and `CC-4410` with your own key and value. A tag filter's key and value are part of the URL and can appear in request logs.